Learning that a marketplace has a newer version of an installed Claude Code plugin became easier in release 2.1.277. A user who tries to install a plugin they already have is told when a newer version is offered and is pointed to `claude plugin update`. The command that reports this is:

```
claude plugin install
```